**Prompt tuning for cost on the Claude API: when do I quit?**

Stop when two prompt variants in a row fail to beat the incumbent by more than the noise band. The incumbent is your current best configuration, and the noise band is the range of variation that your eval shows between runs of the same setup. A variant that looks slightly better but sits inside that range does not count as a win.

For example, if variant C and then variant D both land within noise of the incumbent, the prompt rounds are over and the incumbent prompt stays. This rule belongs to an eval-driven cost-reduction search for a Claude app, in which you have an eval to measure quality against while you lower cost.